A university that runs Canvas by Instructure and also uses Claude for Education, Anthropic's university offering, may ask whether the two can be connected. They can, and the piece that gets set up inside Canvas is called the Claude LTI. Someone looking for the Canvas integration should therefore search for the Claude LTI by that name, under the Claude for Education topic in the Claude Help Center.